To save reviewers a click, Amara plans to put her test code into the same pull request as her Model Context Protocol proposal. She assumes the process demands that both arrive together.

It does not. SEP-2484, the Final Process proposal created 2026-03-27, considered requiring conformance tests inside the SEP pull request itself and rejected the idea. Doing so would couple two independent review processes that have different maintainers and different CI.

The adopted design keeps them apart. For a Standards Track SEP that changes observable protocol behavior, the conformance scenario (executable checks of the SEP's normative requirements) and its traceability file, `sep-NNNN.yaml`, are merged into the MCP conformance repository. Test code goes through that repository's normal PR review. Amara should open a separate pull request there, and it must be merged before her SEP is marked `Final`.